Developers on Rahul's team report that their Claude Code cloud sessions open with a notice saying they started without host config. Rahul recently added large files to the host config directory, and his runner command includes `--host-config-snapshot memory`.

The self-hosted runner, which executes sessions in a self-hosted environment (public beta on Team and Enterprise plans), seeds each session from a startup snapshot of that directory. In `memory` mode it holds the whole snapshot on the heap, capped at 64 MiB. Over the cap, sessions start without host config and show the notice.

Rahul can shrink the directory or switch to `--host-config-snapshot disk`, the default, which copies the snapshot under `--base-dir`. After switching he should read the logs: when the runner can't write the disk snapshot, it logs the failure and uses `memory` for that run. The flag requires Claude Code v2.1.271 or later.